**A repository or shell can put Claude Code on a gateway**

A Claude Code session can end up on an LLM gateway because of a file in the repository, not only because of what a developer set in a shell. This matters to admins, since dynamic workflows switched off at claude.ai/admin-settings/claude-code can still run in gateway sessions. When checking how a session got there, look at the developer's shell and at settings files, a repository's `.claude/settings.json` among them, for the `ANTHROPIC_BASE_URL` variable.